`stop_reason: "tool_use"` marks a Claude Messages API response in which Claude called a tool and then stopped. Claude can think before it makes the call. In this response from `claude-opus-5-6`, the `content` array contains a `thinking` block first and a `tool_use` block, the call itself, second.

```json
{
  "id": "msg_014p7gG3wDgGV9EUtLvnow3U",
  "role": "assistant",
  "content": [
    { "type": "thinking", "thinking": "", "signature": "EosnCkYICxIMMb3L" },
    {
      "type": "tool_use",
      "id": "toolu_01T1x1fJ34qAmk2tNTrN7Up6",
      "name": "get_weather",
      "input": { "city": "San Francisco" }
    }
  ],
  "model": "claude-opus-5-6",
  "stop_reason": "tool_use",
  "usage": { "input_tokens": 610, "output_tokens": 74 }
}
```